**`monitors/monitors.json`, `.lsp.json` and `workflows/`**

These three paths are each enough to make a plugin version `privileged` in the `reach` field of the Claude Enterprise Plugins API, unless the version is already `remote`:

- `monitors/monitors.json` counts as a monitor, a background command that keeps running during a session.
- `.lsp.json` at the plugin's root counts as an LSP (Language Server Protocol) server.
- Any file in a root-level `workflows/` folder counts as a workflow, a script that Claude Code can run.

`components` lists no monitors, LSP servers, workflows or app settings, so a version can be `privileged` or `remote` while that list is empty.